`ANTHROPIC_BASE_URL` sessions were changed in Claude Code 2.1.285: a session behind a custom base URL uses the 1M context window of models that have one, namely Opus 4.7+, Sonnet 5+ and Fable. Users whose gateway stops at 200K are told to run this command:

```
/autocompact 200k
```